**"This plan was generated in plan mode and has not been executed."**

That sentence ends every plan file saved by the Claude Cookbook's chief of staff notebook (September 2025, Python Claude Agent SDK), telling a reviewer that the agent only drafted the steps. At the top, beneath the title, the reader finds when the file was Created, a Prompt summary, the Model used and the Plan Source it was extracted from. Header and footer are both written by `save_plan_to_file`.

```python
f.write(plan_content)
f.write("\n\n---\n\n")
f.write("*This plan was generated in plan mode and has not been executed.*\n")
```